**Q: Am I right that Windsor.ai for Social Ads has a skill for ranking and comparing performance across all the platforms, beyond the single-platform ones?**

You are. The skill is `social-ads-insights`, part of the Windsor.ai for Social Ads plugin for Claude. It does four things with paid social performance: it reports, ranks, compares and trends it. Its scope spans Meta Ads, TikTok Ads, LinkedIn Ads, Pinterest Ads and Snapchat Ads, all through Windsor.ai. The metrics that it uses include spend, impressions, reach, frequency, clicks and CTR (click-through rate). Skills such as `linkedin-ads` or `snapchat-ads`, by contrast, each deal with one platform.